A minimum touch target of 44x44 CSS pixels, listed as criterion 2.5.5, is one of four checks on whether an interface can be operated. The other three concern the keyboard and focus: every function reachable by keyboard (2.1.1), a focus order that is logical (2.4.3) and a focus indicator that is visible (2.4.7). They make up the Operable heading in the WCAG 2.1 AA quick reference of the accessibility-review skill, which Anthropic publishes in the Design plugin of its knowledge-work-plugins repository.